An operations engineer at a logistics firm wrote a script to look up the details of a bot identity in his company's Claude organization. He reached for the Admin API key he already had, put it in the request, and could not get the lookup to work.

The credential is the problem. The Claude API's Get Service Account endpoint, `GET /v1/organizations/service_accounts/{service_account_id}`, which returns a named non-human identity by its ID, does not accept Admin API keys. It requires an OAuth access token that carries the `org:admin` scope.

To fix the script, he obtains such a token, either by running `ant auth login --scope org:admin` or through a workload identity federation rule, and sends it in the `Authorization: Bearer` header in place of the key.